A lead developer at a small logistics company spends half her day acting as a dispatcher. She opens one coding session for the database change and another for the front end, then copies results between them by hand. She wonders whether Anthropic has addressed this kind of overhead.

It did on September 17, 2026, when Anthropic announced redesigned Claude projects in a post titled "Projects redesigned: from folder to conversation." The new experience was made available in beta in Claude Code. Anthropic's stated reason matched her complaint: managing multiple sessions across a build used to require users to divide the work, juggle handoffs and stitch the results back together. In a redesigned Claude Code project, the user describes what needs to get done and Claude manages the work.